`allowedWorkspaceFolders` in Claude Desktop on third-party (3P) can combine a writable folder with a read-only one in a single list:

```json
[{"path": "~/Documents/Claude"}, {"path": "/Volumes/Shared/Reference", "mode": "ro"}]
```

The first entry sets no `mode`, so it uses the default `rw` and users work in their own folder. The second entry lets them consult the shared reference folder without changing it. In Code sessions other than SSH remote sessions, `ro` covers Claude's file tools only and isn't enforced for shell commands.